"What actions can it take, and on whose behalf?" is the second question in Anthropic's four-question framework for assessing agentic AI risk. Deputy CISO Jason Clinton explains that read-only access is a different concern from read/write, and that tool calls, code execution and network egress each widen the aperture. The question also covers identity: every action happens under some identity, and the reviewer needs to know whose.